Pulpit AI's integration of Claude is described as smooth and efficient in Anthropic's case study on the sermon-to-content company. CTO Andy Waters summed it up: "Integrating Claude into our platform was quick, required minimal prompt engineering and had high-quality outputs." Prompt engineering refers to the work of refining the instructions given to a model. The model that the case study names for this integration is Claude Sonnet.